An IT lead at a plant running Infor M3 wants to know which system wins when identifiers conflict, and what M3 calls each one. In the join-keys reference of the Claude for Manufacturing plugin's `data-consolidate` skill, the ERP (enterprise resource planning system) is the source of truth for four join keys. Part number links product, production, quality and purchasing, and its reference is the ERP item master in NetSuite or Infor M3. Production work order number links the production run, output, quality results and cost; in Infor M3 it is the manufacturing order number. Sales order number links customer commitment, production and shipping; in Infor M3 it is the customer order number. Supplier ID or vendor number links purchase orders, incoming material and supplier quality.